Most of what Nadia's release agent does runs safely confined, but an occasional deployment step needs the real machine. She would like the agent to ask in those cases. In the Python Agent SDK, the sandbox option `allowUnsandboxedCommands` provides this, and it defaults to `True`. While it is enabled, the model can request to run a command outside the sandbox by setting `dangerouslyDisableSandbox: True` in the tool input. Claude Code then evaluates permissions for that request.

```python
options = ClaudeAgentOptions(
    sandbox={"enabled": True, "allowUnsandboxedCommands": True},
    permission_mode="default",
    can_use_tool=can_use_tool,
)
```

Here `can_use_tool` is Nadia's own async handler, which allows or denies the tool requests it receives. A command running with `dangerouslyDisableSandbox: True` has full system access, so the handler must validate these requests carefully. Some requests skip it, for example those that an allow rule approves.